**Review comments on a pull request: "give the escalation session one more tool"**

This Python change targets Claude Managed Agents. A support agent normally runs with a fixed list of tools, and escalated tickets need one additional tool, held in `refund_tool`. The submitted code:

```python
session = client.beta.sessions.create(
    agent={
        "type": "agent_with_overrides",
        "id": agent.id,
        "tools": [refund_tool],
    },
    environment_id=environment_id,
)
```

**Comment 1 (approved).** The choice of `agent_with_overrides` fits. That form of the `agent` parameter replaces parts of an agent's configuration for one session, so the extra tool is granted without versioning the agent. It accepts `id`, an optional `version`, and any of `model`, `system`, `tools`, `mcp_servers` and `skills`. Since `version` is omitted, the session builds on the latest version.

**Comment 2 (blocking).** The `tools` value will not be appended to the agent's tools. Overrides never merge, so this session would have `refund_tool` and none of the agent's other tools. The override has to list every tool that the session should have. With `support_tools` holding the agent's existing tool entries:

```python
"tools": support_tools + [refund_tool],
```

**Comment 3 (for future edits).** Each overridable field has three states. Leaving a field out inherits it from the referenced agent version, which is why `model`, `system`, `mcp_servers` and `skills` need no mention here. Supplying a value replaces the agent's value in full. Sending `null`, or `[]` for a list, clears the field for the session, so those fields should not be filled with `None` as a placeholder. Clearing works in full for `system` and `skills`, while `model`, `tools` and `mcp_servers` each have exceptions that return a 400 error.